No built-in network client and no telemetry: that is what one Claude marketplace listing states about its set of 15 Agent Skills for organic social media posts. The listing labels the package instruction-only. The claim is the listing's own, and the plugin it applies to is Social Posts Skills - Automations.app on claude.com.